Several engineers have told a developer experience specialist that the AI coding tool sometimes goes nowhere for them, but nobody can say when or why. She wants the data to point at the trouble spots.

The Claude Code ROI guide's pseudocode looks for three problematic patterns in Claude Code telemetry:

```
problemPatterns = {
  longUnproductiveSessions = filter(
    duration > 30min AND claude_code.commit.count == 0,
    group by (developerId, sessionId)
  ),
  toolRejectionHotspots = filter(
    claude_code.code_edit_tool.decision{decision="reject"} > 10,
    group by (developerId, tool)
  ),
  apiErrorPatterns = group by (error, model) {
    count(claude_code.api_error)
  }
}
```

The first finds sessions longer than 30 minutes that produced no commits. The second finds developer and tool pairs with more than 10 rejected edit decisions. The third counts `claude_code.api_error` by error and model. The guide sits in Anthropic's claude-code-monitoring-guide repository on GitHub.